**I'm new to this and not very comfortable on the command line. How does someone start a job in Claude Code on the web?**

No terminal is needed. Claude Code on the web, later renamed cloud sessions, starts coding sessions from the browser. The developer connects their GitHub repositories and describes what they need, and Claude handles the implementation. When Anthropic announced the feature on October 20, 2025, it directed users to claude.com/code to connect their first repository and start delegating tasks.